**What an entry on a telemetry destination's workspace list contains**

A timestamp, a destination ID, a workspace ID and an object type: these four values form an entry in the example 200 response for the Claude API request `GET /v1/organizations/telemetry_destinations/{destination_id}/workspaces`. Their field names are `created_at` (shown as `"2019-12-27T18:11:19.117Z"`), `telemetry_destination_id`, `workspace_id` and `type`, and the last is set to `"telemetry_destination_workspace"`. List Telemetry Destination Workspaces returns such entries inside its `data` array.